A cloud-tools vendor resells Claude API access to game studios and is about to start labeling each studio's traffic. The release manager notices that many studio conversations stay open for days, and proposes holding the labels back until every one has finished.

The labels are `passthrough` user profile IDs, which identify companies that buy API access from the vendor. A conversation that began with no ID and then gains a `passthrough` ID has switched midway. The API can drop its earlier thinking blocks, and token counts can leave them out. A request to continue a message thread returns `404`, after which the SDK thread helper replays the conversation in a new thread. These effects are expected for conversations in progress at rollout, and they aren't a reason to wait. The vendor should start sending each studio's ID anyway and keep it the same on later requests.